To find out how organizations were putting AI agents to use, and where they saw opportunity for agents in 2026, Anthropic worked with the research firm Material on a survey of technical leaders. More than 500 of them were surveyed, all in the United States, and they spanned a range of company sizes and industries. Anthropic presented the findings in The 2026 State of AI Agents Report.